Meridian Connector for QuickBooks, the Claude marketplace plugin for working with QuickBooks Online from within Claude, handles supporting documents as well as transactions. It can upload receipts and supporting files and attach them to QuickBooks transactions. Its listing also says that it can automatically fill in a firm-specific reporting template, meaning the template that belongs to the user's own firm.